**How does Prosper Global plan to scale its Claude use without it becoming haphazard, and where does the API fit?**

Nayid Orozco, AI Solutions and Delivery Manager at the humanitarian organization Prosper Global, addressed both points in Claude's customer story on the organization. On keeping growth orderly, he said, "Underneath all of it, we are building an AI adoption and governance framework so that expansion stays deliberate and responsible rather than ad hoc." The framework was still being built when he spoke. As for the Claude API, moving the heavier production work onto it is, in Orozco's words, what makes that scale "realistic rather than theoretical." Prosper Global uses the Claude Enterprise interface for day-to-day work and the Claude API for production work such as automated grading of community feedback.